**Keeping earlier thinking blocks valid through a gateway**

To keep the provider from rejecting the thinking blocks that a Claude Desktop on 3P session sends back, an LLM gateway leaves three request fields alone: `system`, `tools`, and `messages`. The first entry of the `system` array, an attribution block added by Claude Code, has to reach the provider too. On models with preserved thinking, which tie each thinking block to the preceding content, this is the requirement to forward request content unchanged.